# Code review: a Claude Approvals policy file

A teammate adds this file for Claude Approvals, the GitHub pull request check in public beta on Team and Enterprise plans. A policy is a list of rules, and this one has a single rule.

```yaml
# .claude/approvals.yml
version: 1
mode: observe
rules:
  - purpose: "A change takes two people, and Claude doesn't approve."
    paths: ["**"]
    verdict: { claude: comments, seats: 2 }
    advisory: [claude/code_review]
```

**On `mode: observe`:** This is a sound start. In observe mode the check shows what the policy would decide without enforcing it.

**On `purpose` and `paths`:** The `purpose` text explains why the rule exists, and it agrees with the verdict. The `"**"` pattern makes the rule match every file.

**On `verdict`:** With `claude: comments`, Claude doesn't approve. Note that `seats: 2` asks for two people and the author can be one of them.

**On the suggestion to lower `seats`:** At `seats: 1` the author meets the requirement alone. At `seats: 0` a pull request can merge with no human review, and that holds for bot-written pull requests as well as human ones. If the goal is one approver who didn't write the change, add a rule that excludes authors.

**On `advisory`:** Leave `claude/code_review` listed, because it keeps automatic Code Reviews.

**On the idea of a "tests passed" condition:** That won't work, since conditions can't read CI results. Keep CI as a separate required check in GitHub. A condition can use pull request facts (lines changed, who opened it, target branch) or a classifier's answer, meaning a model's judgment on something like the risk of the change.